**Q: We run GitHub auto-merge on most repos and are about to roll out Claude Approvals. A human always ends up clicking something before code lands, right?**

Not necessarily. Claude Approvals is the Claude Ship check that applies an approval policy you write, and that policy decides how many people have to approve and where Claude can post an approving review. If your policy doesn't require a person's approval and you use GitHub auto-merge or a merge queue, a change can merge without anyone acting. Before you combine them, read through the policy and make sure that it requires a person's approval on every path where you want a human involved. Claude Approvals is in public beta for Team and Enterprise plans.